The Models API shed its beta header requirement on December 17, 2024. Anthropic described it then as serving three purposes within the Claude API. It could be queried for the available models, it could validate model IDs, and it could resolve model aliases, which are alternative names for models, to their canonical model IDs.